**Removing two workarounds from a streaming app**

Mateo's coding assistant carries two patches. One reads the raw stream itself so that he can see event names his SDK does not recognize. The other writes tool definitions by hand because a helper would not take a field he needed.

Version 0.136.0 of the Anthropic TypeScript SDK, released on 2026-10-20, covered both cases. The client began yielding server-sent events (the messages that make up a streamed response) with unrecognized event names, and the tool helpers began accepting every tool definition field. After upgrading, Mateo's stream loop should expect event names that it has no case for.

His administrator gains something as well: the release added workspace rate-limit updates to the Admin API, and added `data_refreshed_at` and `has_more` to analytics report pages.